**`T01ABCD2EFG` or `slws_…`: picking the ID for the inner loop**

Enumerating Slack channels for a Claude audit is a nested loop: workspaces outside, channels inside, inherited values requested for both (`include_inherited` true), and no page skipped. The inner call wants Slack's identifier, such as `T01ABCD2EFG`, rather than the `slws_` one. It lives in `slack.workspace_id` (Java `slack.workspaceId`, PHP `slack.workspaceID`, C# and Go `Slack.WorkspaceID`). The calls are List Slack Workspaces and List Slack Channels in the beta Claude Tag API, for Claude Enterprise organizations.